Version Drift, the Zoom plugin's troubleshooting page for the Flutter Video SDK in anthropics/knowledge-work-plugins, contains an upgrade checklist with five steps:

1. Compare the wrapper's version metadata and changelog with the actual package content.
2. Re-validate API enum names and helper method signatures.
3. Re-test the lifecycle.
4. Re-check event constants and error handling mappings.
5. Re-run smoke tests for the features in use.

The wrapper in step 1 is the Flutter wrapper, which can drift independently of the native SDKs and the docs.